**Timeline: founding years of four Select partners on the Claude Marketplace**

Several firms on the Claude Marketplace service partners page, a claude.com directory of experts who help organizations adopt Claude, state the year they were founded. The four below are all labeled Select, one of the tiers the directory assigns.

**2005: The Adaptavist Group.** The oldest of the four is both a Select partner in the Claude Partner Network and a Claude customer itself. It takes enterprises from AI experiments to governed, production use of Claude, with Claude connected to tools that teams already work in, such as Atlassian, GitLab and AWS. By its own account, Adaptavist serves half the Fortune 500.

**2011: 28Stone Consulting.** This firm builds custom software for capital markets and financial services. Sell-side firms, buy-side firms, market venues and brokers make up its client base. The work covers electronic and hybrid trading platforms as well as legacy system modernization and migration.

**2012: Accedia.** A year after 28Stone, Accedia was founded. It is a European company working in AI and custom software development, and it describes itself as a trusted technology partner for clients in 20 countries on 5 continents.

**2016: 10K Advisors.** The youngest of the group, known as 10K, is a consultancy for Claude and Salesforce. It says that it helps companies "turn AI from promise into production" and that a decade of enterprise delivery stands behind this work.

Eleven years separate the first of these founding dates from the last.